To judge how much room an organization has under its Claude API limits, a team needs two inputs: historical usage and the configured limits. The Usage and Cost Analytics API provides the first. The second comes from the Rate Limits API, part of the Claude Admin API, which provisioning code can also call to audit the limit overrides stored on workspaces and to set or clear workspace limits in place of manual Claude Console edits.